**How do I print all of my organization's Claude API rate limits from Python?**

Use the Rate Limits API, which is part of the Admin API. The Python SDK's default client reads an Admin API key from the `ANTHROPIC_API_KEY` environment variable, and `client.organization.rate_limits.list()` returns the organization's entries:

```python
import anthropic

client = anthropic.Anthropic()

rate_limits = client.organization.rate_limits.list()

for entry in rate_limits:
    models = f" ({', '.join(entry.models)})" if entry.models else ""
    print(f"{entry.group.type}{models}")
    for limit in entry.limits:
        print(f"  {limit.type}: {limit.value}")
```

The loop requests further pages automatically, so you write no paging logic. Each entry is one rate limit group: `entry.group.type` gives its kind, and each item in `entry.limits` has a `type` and a `value`. Keep the `if entry.models` guard, because groups that aren't model groups have no model list.